Priya runs support operations at a payments company. An outage ended yesterday, and she knows the next two days will go to scrolling a chat channel and piecing together what happened before she can write anything for customers. By then, half the people involved will have forgotten the details.

Claude Cowork has a use case for this work: the support incident postmortem, aimed at operations teams. Claude drafts the customer-facing incident review from the record of the war room, the channel where the team coordinated its response. The draft arrives with the impact quantified and with owners assigned to the remediation work. Priya's job shifts from writing on a blank page to editing and sending a document that is already built from the incident's own record.